When a few people in an organization run demanding workloads and need extended capacity, the Claude Team plan doesn't force the whole team onto one seat type. The organization can keep most members on Standard seats and assign the heavy users a seat with all the same features plus significantly more usage. That higher-capacity option is the Premium seat.